**Q: Prerequisites for the Archil EDGAR quickstart?**

On your machine, the Archil EDGAR demo in anthropics/claude-quickstarts needs Python 3.10+ with the Archil SDK, `jq`, and the `ant` CLI at version 2.0 or later, logged in:

```sh
pip install -r requirements.txt
brew install anthropics/tap/ant
ant auth login
```

The `pip` line installs the Archil SDK and is run from the demo directory, `managed-agents/self-hosted-sandboxes/archil`.

On the Archil side, you collect three things from the Archil console at console.archil.com. The first is a disk, which you refer to by its `dsk-...` ID. The second is an API key, found on the API keys page. The third is a Disk Token, found on the disk's own page. The API key and the Disk Token are separate credentials.